Priya builds a delivery-tracking panel that appears inside Claude conversations. She copied her company website's look wholesale: a teal background, teal borders, and dark teal text. Next to Claude's own interface, the panel looks pasted in from somewhere else, yet marketing still wants the brand visible.

Her panel is an MCP App, an interactive interface shown within Claude's conversational flow, and Claude's design guidelines for MCP Apps draw the line she needs. All structural elements use the host's color tokens, the style variables that Claude supplies to the app. Structural means backgrounds, text, borders, and icons. Her brand colors are allowed for accents and identity, while the core UI uses the provided palette.

Priya switches the panel background to a token such as `color-background-primary`, moves text, borders, and icons to host tokens too, and keeps teal as an accent.